A custom UI should wait until join and start work reliably with the default, full UI, and before that a developer should make sure the project really embeds Zoom's Meeting SDK for Web Client View instead of relying on a REST `join_url` alone. Both pieces of advice belong to step 1, "Confirm Integration Surface", of the Meeting SDK Web Client View 5-Minute Preflight Runbook that ships with the Zoom plugin in Anthropic's knowledge-work-plugins GitHub repository.